**Letting Claude's code call your tool**

A developer who wants Claude to run several database queries from one script, without a model round trip per query, needs programmatic tool calling. Two settings in a Claude API request enable it. The tools list includes the code execution tool at version `code_execution_20260120` or later, and every tool that the script should reach names code execution as a permitted calling context. The field for that is `allowed_callers`, as this Python SDK request shows:

```python
client = anthropic.Anthropic()

response = client.messages.create(
    model="claude-opus-5-6",
    max_tokens=4096,
    messages=[{"role": "user", "content": "Which region had the highest revenue?"}],
    tools=[
        {"type": "code_execution_20260120", "name": "code_execution"},
        {
            "name": "query_database",
            "description": "Execute a SQL query. Returns a list of rows as JSON objects.",
            "input_schema": {
                "type": "object",
                "properties": {"sql": {"type": "string"}},
                "required": ["sql"],
            },
            "allowed_callers": ["code_execution_20260120"],
        },
    ],
)
```